**`claude-opus-4-6` and `claude-sonnet-4-6`: the narrowest advisors**

`claude-opus-4-6` and `claude-sonnet-4-6` have fewer valid pairings than any other advisor in the Claude API's advisor tool (beta). The advisor is the `model` in the tool definition, and the executor is the `model` of the request. `claude-opus-4-6` can advise three executors: `claude-haiku-4-5`, `claude-sonnet-4-6` and `claude-opus-4-6`. `claude-sonnet-4-6` can advise two: `claude-haiku-4-5` and `claude-sonnet-4-6`. Using either with a different executor is an invalid pairing and returns `400 invalid_request_error`.